Nonprofit staff members who want to become more confident with Claude, and who are looking for practical ways to apply it in the role they hold, have a guide that they can work through at their own pace. It is part of Claude Academy's Claude for nonprofits collection and is called the "Claude for nonprofits partnership guide for all users".